A freelance mobile developer, Sofia, inherited a Claude Code plugin that stops writes to sensitive files by matching filename endings. She finds the expression awkward to extend and wants to state the goal directly. The inherited check reads:

```bash
if [[ "$file" =~ \.(env|secret|key|token)$ ]]; then
  echo "Credential file" >&2
  exit 2
fi
```

"Regex → Intent" is the matching pattern in the plugin-dev toolkit's hook migration guide (anthropics/claude-plugins-official). It swaps the bash regular expression, run by a script-based command hook, for a prompt hook whose text an LLM reasons about:

```
"Verify not writing to credential files (.env, secrets, keys, tokens)"
```

The regex accepts only four suffixes: `.env`, `.secret`, `.key` and `.token`. The prompt describes what those suffixes stood for, credential files. The guide credits prompt-based hooks with better edge case handling and says they need no bash scripting.